# Porting notes: habits from earlier Claude models that change on Claude Opus 5.5

An application written for an earlier Claude model often carries assumptions about thinking and token counts. Three of them deserve a second look when the target becomes Claude Opus 5.5.

## A hand-set thinking budget

Earlier models offered extended thinking, a manual mode configured with `budget_tokens`. Claude Opus 5.5 uses adaptive thinking, in which the model itself judges how much thinking a request needs and the effort parameter steers that judgment. The same always-on adaptive mode applies to Claude Fable 5.2, Claude Opus 5.6 and Claude Sonnet 5.6. Claude Haiku 5.5 is described simply as "Adaptive", without the always-on label.

## A switch that turns thinking off

No such switch exists for Claude Opus 5.5. A feature flag meant to skip thinking for easy requests has nothing to connect to, so rework it to choose an effort level, which is the control for thinking depth. A Claude API request that leaves effort unset gets `medium` on Claude Opus 5.5. Claude Opus 5.6, Claude Sonnet 5.6 and Claude Haiku 5.5 default to `medium` too, and Claude Fable 5.2 defaults to `high`. Shared code should also allow for models with no listed default effort, since those do not support the parameter.

## A words-to-tokens ratio

The current tokenizer arrived with Claude Opus 4.7. With it, the 1M-token window of Claude Opus 5.5 takes in about 555k words, or 2.5M Unicode characters. Models that predate this tokenizer fit about 750k words into 1M tokens. A 300,000-word corpus estimated at 400,000 tokens under the older ratio comes to roughly 540,000 tokens under the newer one, so chunking rules built on the older figure undercount.